Prompt caching and input trimming stacked on Anthropic's small triage agent. Caching cut that agent's cost by 83% to 86%, and trimming then removed a further 21% to 26% from the bill. On a research agent, caching reduced cost by a factor of 4.8 to 7.2. Among Claude Platform cost levers, caching is the first to try: it has no quality cost and makes responses faster. Input trimming leaves latency neutral.